A developer at a research-briefing service is asked to price out Claude Fable 5.2 for the weekly reports currently written by Claude Opus 4.7. He needs to know what the swap would alter.

Claude Fable 5.2 costs $8 per million input tokens and $40 per million output tokens, compared with $5 and $25 for Claude Opus 4.7. Size limits match: a 1M-token context window and 128K max output on the synchronous Messages API. Adaptive thinking, where the model decides how much to think, is always on for Claude Fable 5.2. The effort parameter that steers it defaults to `high` on the Claude API. Its reliable knowledge cutoff is June 2026. A report with 100k input and 10k output tokens costs $1.20 at base rates.